**Q: I keep seeing "Agent Skills" mentioned alongside Claude. What are they?**

Agent Skills are what Anthropic introduced as "a new way to build specialized agents using files and folders." A skill takes the expertise, procedures and best practices of a person or an organization and turns them into a reusable capability. According to Anthropic, Claude can then apply that capability automatically, every time. Physically, a skill is a folder containing a file named SKILL.md, which holds instructions written in Markdown. The specialized knowledge lives in those files and folders, and it can be used again whenever the same kind of work comes up.